The **Permissions** tab of your app controls which scopes it may request when signing in with Claude, a Beta Service. Requesting a scope that isn't allowed fails differently depending on the route. A standard authorization request ends at an error page with no redirect. The pushed authorization request (PAR) endpoint or the token endpoint returns `invalid_scope`. In both cases, either turn the scope on from the **Permissions** tab or remove it from the request.